**We paused workflows for a week. Is flipping the `type` back enough?**

*I planned to send only `workflows: {"type": "enabled"}` and let the merge fill in the rest.*

The merge won't fill it in. Claude Managed Agents (beta) does merge an `agents.update()` into a stored `multiagent_20261001` block level by level, but a member whose `type` differs from the stored one is replaced whole. Going from `disabled` to `enabled` is exactly that kind of change, so the member you send becomes the entire member.

Put the member's `inline_agents` and `predefined_agents` in the same update as the new `type`. Each object in that update needs its own `type` too, including the outer block with `multiagent_20261001`. Sessions created before the update keep the setting they copied at creation.